**No need to poke a session to keep it alive**

Beatriz, a QA engineer, leaves a Claude Code background session on a recurring `/loop` check of a flaky test suite. Worried that it will be shut down between checks, she opens it every half hour just to show activity.

She can stop doing that. The supervisor, the background service that hosts the sessions shown in agent view (research preview), keeps a session's process running while it is working, paused on a permission prompt or other dialog, or attached.

Working is defined broadly. A running subagent, workflow, monitor or MCP task counts, and so does a pending session-scoped scheduled task such as a `/loop` wakeup. Her session's process keeps running while it waits for the next iteration. The sessions that the supervisor can stop are those finished or waiting for a message and unattached for an hour or more.